**Does clearing tool results break prompt caching?**

It does at the moment content is cleared. Tool result clearing is the `clear_tool_uses_20250919` strategy of context editing, a Claude API beta that uses the header `context-management-2025-06-27`. It removes older tool results once the conversation passes a configured threshold. Whenever it removes something, the cached prompt prefixes are invalidated, and you pay cache write costs for that clearing. The loss of the cache isn't permanent, though: the edited prefix gets cached, and the requests that follow can reuse it. Expect a cache write each time clearing happens, with reuse of the new prefix available afterward.